**Q: What design conventions does anthropic-sdk-rust expect for helpers, naming, file order and caching?**

Its CLAUDE.md starts from asking how the repository already does a thing, so a new sibling follows the shape of the existing ones. The specific rules are these:

- Extend a shared helper rather than writing a copy in a feature's folder.
- Inline a helper that has one caller.
- When you extract a helper, move every existing caller to it in the same PR.
- Name things for what they mean, not how they are built.
- Order a file by importance. What a reader came for goes at the top, and small internal helpers go at the bottom.
- Add a cache only for a cost you have measured, and give the number in the PR.